**Porting a quick FAQ bot from Claude Fable 5.1 to Claude Fable 5.2 at `high` effort. Should I reword "answer directly without deliberating" more forcefully?**

Delete the line and change the effort level. Claude Fable 5.1 usually obeyed that kind of instruction, but on Claude Fable 5.2 it doesn't stop the model from thinking at `medium` effort or above. That range includes `high`, the default for Claude Fable 5.2 on the Claude API. Effort is the setting that controls how much the model thinks, how long a turn takes, and how many tokens it uses, so lowering it is the way to reduce thinking. Test the lower level against your own evals to confirm that answer quality holds.